After a string of refused tool calls, a developer at a solar-panel installer spent an afternoon softening the wording of her quoting agent's instructions, assuming that the server found something alarming in them. The refusals continued.

Under the `auto` permission policy in Claude Managed Agents, `"deny"` does not always reflect a view about danger. The `reason_code` inside the event's `evaluation.evaluated_permission` separates the cases. `high_risk` marks a call that the server evaluated as high-risk. `indeterminate` on a denial means that the server reached no determination and did not hold the call for approval, which can happen, for example, when the organization is out of credits or at a spend limit.

```json
{ "type": "auto", "evaluated_permission": { "type": "deny", "reason_code": "indeterminate" } }
```

On seeing this `evaluation`, she should check the organization's credits and spend limit before examining the call's input. Those are examples of causes, not a full list.